The `AgentCreateParams` builder in the Java SDK describes a Claude Managed Agents (beta) agent through `.name(...)`, `.model(...)`, `.system(...)` for the system prompt and `.addTool(...)` for tools. Its built result is the argument of `client.beta().agents().create(...)`. In this snippet, `toolset` is an already built `BetaManagedAgentsAgentToolset20260401Params`.

```java
var params = AgentCreateParams.builder()
    .name("Coding Assistant")
    .model(BetaManagedAgentsModel.of("claude-opus-5-6"))
    .system("You are a helpful coding assistant.")
    .addTool(toolset)
    .build();
var agent = client.beta().agents().create(params);
```

Agents are persistent, so this call belongs in setup code rather than in the request path.